The Figma Connector allows Claude to access designs within Figma. It is one of Claude's Connectors, the integrations powered by the Model Context Protocol (MCP). According to Anthropic's article of October 31, 2025, this access lets Claude Code create working prototypes of websites, applications or user interfaces based on designs that were created in Figma.